In its table of control types, the data-explorer template of Claude Code's Playground plugin matches each kind of user decision to an interface control. For selecting from available items, it recommends clickable cards or chips, with table names, columns and HTTP methods as examples. For on/off features, it recommends a toggle, and its examples are "show descriptions" and "include header". The template applies to interactive HTML playgrounds about queries, APIs, pipelines or structured configuration.